**Just checking I've got this straight: in the TRES-vs-DeBank report, "Missing" means TRES has the asset and DeBank doesn't, and "Untracked" is the other way round?**

That is correct. In the report from the tres-asset-balance-validation skill in the TRES Finance plugin for Claude Code, the grey Missing badge (`#6b7280`) marks an asset that is in TRES but not found in DeBank. The blue Untracked badge (`#3b82f6`) marks an asset that is in DeBank but not tracked in TRES. A third badge that does not grade a delta is Position, in purple (`#a855f7`), which marks a DeFi position token with or without TRES data.